**Mid-conversation system messages for relaying user follow-ups**

A mid-conversation system message in the Claude Messages API can carry a follow-up that a user types while Claude is still running tools for the previous request. Placed after the next tool result, it lets a supported model such as Claude Opus 5.6 fold the input into its current work without switching to it as a fresh request. Claude Sonnet 5.5 and Claude Haiku 5.5 call for another placement: add the user's words as a `text` block after the last `tool_result` in the same `user` message.